**Q: Terminal value covers the years after the forecast, so I assume the initiating-coverage skill discounts it six periods in a five-year DCF. Correct?**

No, it discounts it five periods. In the Task 3 valuation workflow of the initiating-coverage skill (Anthropic's financial-services repository), the terminal value takes the same discount factor as the final forecast year:

```
PV of Terminal Value = Terminal Value / (1 + WACC)^5
```

WACC is the weighted average cost of capital. Enterprise value is then the total present value of the projected free cash flows plus the present value of the terminal value. In the workflow's worked example, a $6,175M terminal value times 0.5988, the factor also applied to 2029 cash flow, gives $3,697M. Adding $1,372M for the five forecast years produces an enterprise value of $5,069M.